**Recomputing Claude Code policy every five minutes**

Five minutes equals 300,000 milliseconds and five seconds equals 5,000, which are the numbers needed to have Claude Code refresh a helper-computed policy every five minutes while allowing each run five seconds. The policy helper is an executable the organization deploys to produce managed settings. Both values sit next to `path` in the `policyHelper` object of `managed-settings.json`, under the keys `refreshIntervalMs` and `timeoutMs`:

```json
{
  "policyHelper": {
    "path": "/usr/local/bin/claude-policy",
    "timeoutMs": 5000,
    "refreshIntervalMs": 300000
  }
}
```